An interrupt does not clear the tool calls that a workflow run's threads have left with the client in Claude Managed Agents (beta). They might still be waiting after `user.interrupt`, and the client has to answer them one by one. The way to cancel depends on the call. Where confirmation is requested, the client denies it. Where a custom tool call is already allowed, the client returns a result whose `content` text explains why, for example "Cancelled by the operator", and whose `is_error` is `true`.